**Which Claude models need 30-day retention**

Using Claude Opus 5.6 comes with a condition: data is retained for 30 days unless the organization qualifies for zero data retention with that model. The same condition holds for three Claude Fable versions (5, 5.1 and 5.2) and three Claude Mythos versions (5, 5.1 and 5.2). An organization planning to call any of these should check that its data retention configuration meets the requirement. Anthropic's name for this group is Covered Models.